A third-year student joining a family law clinic assumes that an AI tool will either do his legal work for him or leave him nothing to learn. The opening script of the `ramp` onboarding skill, part of the legal-clinic plugin in Anthropic's anthropics/claude-for-legal repository, addresses this before teaching anything else. It tells the student: "everything I generate is a starting point, not a final answer."

The script then divides the work three ways. The student does the analysis. The professor reviews the student's work according to the clinic's supervision style, the review arrangement recorded when the clinic was set up. The tool handles the formatting and the first draft.

The stated reason is where the student's time should go: on the lawyering, rather than on writing "Dear Judge" for the twentieth time. He sees this script on running `/legal-clinic:ramp`.